**If my key is stored as an environment variable credential in a Managed Agents vault, can a script in the sandbox print it?**

What the script sees is a placeholder. In Claude Managed Agents (beta), a vault's environment variable credential never shows sandbox code the real value directly. The platform substitutes the actual secret only in outgoing HTTPS requests, and only those going to hosts the credential allows.

That arrangement keeps the secret out of the model's direct reach, with one exception: a service can send it back. An endpoint that echoes request headers, for example, would return the real key in its response. These credentials are not available with self-hosted sandboxes.